A property management company plans to let an AI tool sort incoming repair requests by urgency, and its counsel wonders whether a defined phrase in the supplier's list of forbidden uses quietly covers that plan. The vendor-ai-review skill, in the ai-governance-legal plugin of Anthropic's claude-for-legal repository, includes use restrictions among its core terms for this reason. The review establishes what the customer is prohibited from doing, then compares those prohibitions with what the customer actually wants to use the tool for. It also watches for definitional terms, with "automated decision-making" as the skill's example, that could sweep in the customer's intended uses. Counsel would therefore have the vendor's definition read against the repair-sorting plan. The finding Claude returns is a draft for attorney review, and the lawyer decides what it means.